**Finding the classifier's verdict on a call made from code**

To learn what auto mode's classifier decided about a tool call made from JavaScript in Claude Code's experimental Code Mode (v2.1.329 or later with OpenTelemetry events on), start from the call's `request_id`. Search the `tool_decision` events of `REPL`, the tool that runs the code, for that value, and read the verdict there. Several matches leave an ambiguity, since nothing in the events ties the call to one particular piece of code. The detour is needed because a call covered by the classifier's code review carries no `classifier_verdict` of its own.